**Is a `best_effort` test call free?**

*Someone told me that I can probe a Claude fallback credit token with `best_effort`, like a dry run, to see what's wrong with it.*

The probe works, but it's no dry run: that request is billed. Fallback credit (beta, `fallback-credit-2026-07-01`) attaches a token to a refusal so that a retry on another model doesn't pay to cache the conversation twice. To find out why a token isn't being applied, make a test request that sends the token with `mode: "best_effort"`, then read `reason` in the response.

When `usage.fallback_credit.status` is `not_applied`, `reason` names the check that failed. A corrected retry can often still redeem the token within 5 minutes.